`contact_center_user:read:admin` is the classic Zoom OAuth scope for viewing all contact center users' details. Seven Zoom Contact Center APIs are associated with it: Get a user's profile, List users' profiles, List user's devices, List user's queues, List user templates, List users of a skill and Get an inbox's users. The mapping is recorded in `classic-scopes.md`, a reference in the OAuth skill of the Zoom plugin, which lives in the anthropics/knowledge-work-plugins GitHub repository.